How much does a Claude Enterprise member want when they click **Request more usage** in claude.ai? The resulting increase request does not say, because it carries no requested amount. The admin picks the new limit and supplies it as `amount` at approval time. A single call then records that per-user spend limit for the requester and transitions the pending request to `approved`. That call is `POST /v1/organizations/spend_limit_increase_requests/{id}/approve` in the Enterprise-only Spend Limits API, made with an Enterprise Admin API key holding `write:spend_limits`.